After fixing an eval runner's trace writer, it is possible to lint the traces without generating `report.html` again. This is relevant when transcripts in the claude-api skill's full report viewer appeared as one blob or with turns missing. The full report builder provides a lint-only mode for the purpose, turned on with the `--check` flag:

```bash
build-report.mjs <flow> --check
```